**Resetting mic permission for a terminal that isn't Terminal or iTerm2**

*I've used a third-party terminal on macOS for years. It doesn't appear in the Microphone privacy settings, so Claude Code voice dictation is stuck. The reset examples I've seen only cover Terminal and iTerm2. How do I target mine?*

Ask macOS for your terminal's bundle identifier with `osascript`, replacing `AppName` with the app's name:

```
osascript -e 'id of app "AppName"'
```

Take the identifier it returns and put it in place of `<bundle-id>`:

```
tccutil reset Microphone <bundle-id>
```

To finish, quit the terminal fully with Cmd+Q, open it again, start Claude Code, and run `/voice`. macOS then prompts for microphone access, and you allow it.